A developer running a podcast show-notes generator sees `anthropic.RateLimitError` in the logs and assumes that it marks the very first failed attempt. They start writing a loop that repeats the Claude API call straight away.

That assumption is worth checking first. An error reaches the developer's code only after the SDK's own retries, if any, have failed. So when the Python `except anthropic.RateLimitError` branch runs for an HTTP 429, whatever retrying the SDK does for that request is already over. A loop added on top would stack more attempts on those. The handler can instead record `e.request_id` and put the episode aside for later.

The words "if any" matter, because not every failure is retried. For example, once a streaming response has started, an error arrives as an event inside the stream, and the SDK doesn't retry that request.